`claude_project_tag_key_updated` covers several changes to a tag key for Claude projects (a cost code, for example) in the Compliance API feed, `GET /v1/compliance/activities`. The key may have been archived or made active again. It may have been switched between accepting any value and accepting only values from its list. Or a setting changed: the one for asking for a value on new projects, or the one for allowing or requiring the key on chats and sessions.